Before writing any code, the maintainer of a desktop tool for cataloguing museum objects needs two answers. She wants Claude to suggest descriptions for new acquisitions, and she has to know how to bring Anthropic's library into her C# project and whether her project's target framework is recent enough.

The Anthropic C# SDK, the official library for calling the Claude API from C# as of version 10+, is distributed through NuGet under the package name `Anthropic`. One command installs it:

```bash
dotnet add package Anthropic
```

As for the framework, the library requires .NET Standard 2.0 or later. She checks that her cataloguing project meets that minimum, runs the command, and can then add `using Anthropic;` to her code and create an `AnthropicClient` to send the description requests.